Environment changes from an `ant` CLI admin sign-in to a Claude Console organization stay inside one shell. Clearing the API key variable and exporting the `org:admin` token leave the environment variables of your other shells untouched. That gives two ways to reverse them. The first is to close the shell. The second, for a shell you still want, is to remove the token variable and then give `ANTHROPIC_API_KEY` its value again if you use it:

```bash
unset ANTHROPIC_AUTH_TOKEN
```